A consultant at a translation bureau tagged a Claude chat with a client code, then moved the chat into a project that had no client code. Her later usage shows up with no code, although the bureau requires the tag.

This is expected in the Usage and Cost Analytics API's reports by project and project tag (beta, header `analytics-usage-cost-2026-08-24`). Grouping by `tags.claude_apps[<key>]` reports chat and session tags, and some rows carry a `null` value even if the tag is required. One source is usage in a project that had no value for the tag, even if the chat or session had one before moving there. Another is usage in a chat or session that had no value, which includes every incognito chat.

The bureau's report should keep these rows as an untagged line, because its rows won't add up to the total without them.